**Where in the Anthropic Python client do federation rules live? I can't find the right attribute.**

They sit under `client.organization.federation.rules`, where Workload Identity Federation rules are created with `create(...)`, enumerated with `list(...)` and soft-deleted with `archive(...)`:

```python
client = anthropic.Anthropic()

for rule in client.organization.federation.rules.list(
    issuer_id="fdis_01ABCDEFabcdef0123456789XY"
):
    print(f"{rule.id}: {rule.name}")

rule = client.organization.federation.rules.archive("fdrl_01ABCDEFabcdef0123456789XY")
print(f"archived_at: {rule.archived_at}")
```

Drop `issuer_id` to list rules without filtering by issuer. For a single rule over HTTP, the path is `/v1/organizations/federation_rules/{rule_id}`: send `GET` to read it and `POST` to update it. All of these calls need an `org:admin` OAuth token, which the SDK picks up from `ANTHROPIC_AUTH_TOKEN`, since Admin API keys aren't accepted.